When a company decides not to fix a shortfall against an AI regulation, the decision is written down together with its rationale and the person who accepted the risk, on the view that this is better governance than silently leaving the risk unaddressed. Requirements already met, those with a gap rating of None, are listed separately so the legal or executive summary can show the company's real position. Both lists, headed "Accepted gaps" and "Already compliant", belong to the remediation plan of the `reg-gap-analysis` skill in claude-for-legal, within Anthropic's AI Governance plugin.